The `cold-start-interview` skill in the ip-legal plugin of Anthropic's claude-for-legal repository records the IP areas a user practices in the `## IP practice profile` section of the practice profile. It then tells Claude to calibrate the remainder of the interview to that answer by skipping playbook questions for any area the user does not practice. Every part of the interview is run when the user picks "all."